DAU, WAU and MAU, as the metrics-review skill in Anthropic's product-management plugin describes them, count the unique users who perform a qualifying action in a day, a week or a month. The skill treats the meaning of "active" as a key decision: it could be a login, a page view or a core action. It advises defining the term carefully, because different definitions tell different stories.